**Q: Isn't the effort level always `high` in Claude Code if I never touch it?**

No, the default effort level (how much Claude reasons before responding) depends on the model:

* `medium`: Fable 5.2, Opus 5.5 and later, Sonnet 5.5 and later, and Haiku 5.5
* `xhigh`: Opus 4.7
* `high`: the other models that support effort, such as Opus 4.6 and Sonnet 4.6

One exception comes from your organization. If it sets a default effort level for its organization default model, that level is the default whenever you run that model. Claude Code uses the default only when nothing else sets the level: no `CLAUDE_CODE_EFFORT_LEVEL` variable, in-session pick, `--effort` flag or applicable setting.